# Questions and Answers: Working Across Many Files with Claude

These answers concern file creation, the Claude feature for creating and editing spreadsheets, documents, presentations and PDFs directly.

**Can several messy inputs become one spreadsheet?**
Yes. Claude combines information from different file types into a native workbook. A text file of meeting notes and an existing CSV tracker, for example, can merge into a multi-sheet Excel file with live formulas and formatting.

**Is that workbook still editable afterward?**
It is fully editable in Excel. Changing a value updates the calculations that depend on it, and newly added data picks up the formatting rules automatically.

**Does it work in the other direction, from one input to many outputs?**
It does. From a single CSV of several hundred survey responses, Claude can produce a PowerPoint of key findings and visualizations, a PDF report containing an executive summary and recommendations, and an Excel workbook with tabs for raw data and analysis. All three tell a consistent story.

**Where do those deliverables open?**
Each one opens directly in Office or Google Workspace.

**What if the same change is needed across a mixed set of files?**
Claude can batch edit Word documents, PDFs, Excel sheets and PowerPoints in a single pass, and the original formatting of each is kept.

**Will a batch edit replace text that should have stayed?**
Claude's find-and-replace reads context. In a demonstration it kept "Acme Inc." in legal sections while writing "Acme" everywhere else, and it converted prices from Euros to USD while leaving historical data intact.